The memo skill in the legal-clinic plugin (Anthropic's claude-for-legal repository) treats strengths and weaknesses as apparent from the facts, not as settled. A strength is a fact that seems helpful, with the reason, and the student should test it. A weakness is a fact that seems harmful, with the reason, and the student should assess how serious it is. Where the answer turns on the state's rule, Claude is told to add this flag:

```
[UNCERTAIN: whether [X] is actually a weakness — depends on [State] rule on [Y]]
```